Before a release goes out, an engineer may want to verify tests, review the changes, check dependencies and confirm that a rollback plan is in place. A checklist for those checks can be tailored to a particular service and its changes, such as `auth-service v2.3.0`. The engineering plugin in the `anthropics/knowledge-work-plugins` repository, published by Anthropic, generates it through the `/deploy-checklist` command.